"Cost per completed task" is the measure by which Claude API spending should be judged, in place of cost per token. A token price says what input and output cost. It does not say what it costs to get the job finished. For that reason each cost decision on the Claude API reads two things together, the spend and the quality of the result, and a change is not assessed on its price effect alone.